Structured outputs, which make Claude's responses follow a developer's schema, have stable status on every platform that supports them. Those platforms are the Claude API, Amazon Bedrock, Amazon Bedrock (bedrock-runtime), Claude Platform on AWS, Claude Models on Google Cloud (Anthropic managed), Claude Models on Google Cloud (Google managed), and Microsoft Foundry.